A tutorial about a model-railway layout planner is nearly finished. The planner keeps track plans and wiring decisions between chats, and the author wants a sidebar on data handling. Her draft guesses that a feature which saves notes can qualify for zero data retention or for HIPAA, but not both.

The guess is wrong for Claude Platform's memory tool, which lets Claude create, read, update and delete files under `/memories` that persist between sessions. The tool is eligible for zero data retention (ZDR) and is also HIPAA eligible, so an application that must meet both requirements can use it. One condition belongs in the sidebar: restrictions on the ZDR eligibility apply to Covered Models. Both statuses apply to `/v1/messages` with the `memory` tool. The saved files live in storage run by the application, and the developer controls their retention.